**Q: I'm new to this, and big catalogs overwhelm me a bit. If I add the AWS Marketplace plugin to Claude, will it give me any guidance while I browse, or do I have to know exactly what I want?**

The plugin's listing in the Claude marketplace says it offers guidance as you go. It names three kinds of help that arrive while you explore the AWS Marketplace catalog: contextual suggestions, relevant insights, and next best action suggestions. The listing adds that all of this happens within Claude, so the suggestions and insights come to you in the same place where you are exploring the catalog.